A members-only Sign in with Claude app (beta) admits just the members of your Claude Console organization and goes live with no review. To set one up, select your organization under **Who can link** on the **Settings** tab and save; the status then reads **Active**. Members keep signing in while a change to the app is under review. Opening the app to other people later is riskier, as it can stop members from signing in until Anthropic approves it.